To see Claude Code in action, learn about parallelizing it, or study automated debugging and enhancements with Model Context Protocol (MCP) servers, a learner on Claude Academy can turn to one group of lessons. The same group gives two lessons to Computer Use, one of them on how it works, and closes with the qualities of agents. Within the course "Claude with Amazon Bedrock", these lessons make up the module named Agents.